The optional `source` field of `current-audio-change`, the Zoom Video SDK for Web event for local audio state, indicates who caused the change. `active` stands for a user action. `passive(mute all)` means the host muted everyone, `passive(mute one)` means the host muted the local user, and plain `passive` means the host unmuted the local user.

```typescript
client.on('current-audio-change', (payload: {
  action: 'join' | 'leave' | 'muted' | 'unmuted';
  type?: 'computer' | 'phone';
  source?: MutedSource | LeaveAudioSource;
}) => {});
```